Can a person detach or delete the on-call Bundle while manual Claude Tag changes are restricted? Yes: Claude Tag read-only mode lets people attach, detach, and delete the on-call Bundle and a channel's own Bundle wherever they're attached. The refused step is a change of kind, meaning a Claude Tag Bundle becoming the on-call Bundle or going back to being a normal one. Claude Enterprise organizations alone have the Claude Tag API, currently in beta.